An .xlsx model built by an agent in Claude Managed Agents, which is in beta, is written inside the sandbox and reaches the developer through the Files API. Retrieval has two steps, listing the session's files and downloading the wanted file by ID. For the list step, the request includes the `managed-agents-2026-04-01` beta header, which the filter requires, and passes the session ID as `scope_id`. The sandbox location that the agent writes such output files to is `/mnt/session/outputs/`.